**Which of two elements is higher, judging by Claude's y values?**

If Claude reports one form field at y = 90 and another at y = 700, the field at 90 is nearer the top of the image. Larger y means lower down, and larger x means farther right, since both axes start from the top-left corner at `(0, 0)`. Code that assumes a bottom-left origin with y pointing up would flip every result vertically. The arrangement Claude uses is the standard image coordinate convention.